An engineer at a mapping company watches his managed agent's session, which has several threads, crawl along. Each thread asks for a slow image-processing tool, and his machine handles the requests strictly in a queue while most of its cores sit idle.

This is the default in the Anthropic Python SDK's self-hosted environment runner, the async-only beta feature that runs a managed agent's tools locally: calls run one at a time. Passing a higher `max_concurrent_calls` makes the calls of different session threads run concurrently, and `max_concurrent_calls=None` removes the limit.

The setting carries a condition: once it is raised, the tools must be safe to call concurrently. His image tool writes every result to the same fixed scratch file, so two simultaneous calls would collide. He needs to give each call its own file before raising the number.